Nine binders across four formats, thirteen negatives and no error bars make for a small test of a PD-L1 screen, and none of those negatives was assayed; they are presumed. Each antibody variable region (Fv) appears in two orientations that amount to a single observation, in single-chain constructs made by the guide rather than taken from a marketed format. The KN035 sequence is the camelid-framework domain of PDB 5JDS, which may not match the domain in marketed envafolimab. These limits are the caveats attached to the Binder Gauntlet back-tests in Anthropic's life-sciences repository.